**Q: I'm building a scheduling product where lots of customers each connect their own Zoom account. Does Anthropic's plugin repo have anything that walks through that?**

Yes. The partner-built Zoom plugin in Anthropic's knowledge-work-plugins GitHub repository includes a use-case guide called "Building a SaaS App with Zoom OAuth Integration". It covers creating a multi-tenant SaaS application that integrates with Zoom through User OAuth, so each user authorizes the app individually.

The guide's example scenario is a meeting scheduling SaaS. That app lets users authorize it to access their Zoom account, creates meetings on their behalf, lists their meetings, stores and refreshes tokens securely per user, and handles token expiration and refresh automatically.